**How does Python code in an EKS pod pass its projected token to the Anthropic SDK? Do I write the refresh logic?**

You don't write it. With Workload Identity Federation, the Python SDK reads the identity token from the file and handles both the exchange and the refresh. Wrap the path in `IdentityTokenFile` and hand it to `WorkloadIdentityCredentials`, both imported from `anthropic`:

```python
import os

import anthropic
from anthropic import IdentityTokenFile, WorkloadIdentityCredentials

client = anthropic.Anthropic(
    credentials=WorkloadIdentityCredentials(
        identity_token_provider=IdentityTokenFile(
            os.environ["ANTHROPIC_IDENTITY_TOKEN_FILE"]
        ),
        federation_rule_id=os.environ["ANTHROPIC_FEDERATION_RULE_ID"],
        organization_id=os.environ["ANTHROPIC_ORGANIZATION_ID"],
        service_account_id=os.environ["ANTHROPIC_SERVICE_ACCOUNT_ID"],
        workspace_id=os.environ.get("ANTHROPIC_WORKSPACE_ID"),
    ),
)
```

Set `ANTHROPIC_IDENTITY_TOKEN_FILE` in the Pod spec to where the service-account token with audience `https://api.anthropic.com` is mounted, for example `/var/run/secrets/anthropic.com/token`.